**Does a Claude Admin API key with only `write:project_tags` get to see a project's existing tags?**

Yes. A key limited to the `write:project_tags` scope still sees them, because every request that sets or removes tags returns all of the project's tags. In the project tags beta, that request is Update Project Tags, under `https://api.anthropic.com/v1/organizations/apps`:

```
POST /projects/{claude_project_id}/tags
```

The response isn't limited to the tags that the request touched. If a project has five tags and the key changes one without adding or removing any, the response contains all five. A write-only scope therefore doesn't hide a project's tags from the key.